Calling Schwab at 1-800-647-5465, option 4, is the first step for an advisory firm that wants to use Schwab Advisor Center® information in Claude. The call begins the activation process, and approval from a firm principal is required for the firm's activation. Both the phone number and the approval requirement appear in the Claude marketplace listing for the Schwab Advisor Services connector.